The SDK request span of an Anthropic SDK stream, `anthropic.messages.create`, doesn't adopt OpenTelemetry spans that you start in the read loop. Those spans become its siblings: they sit at the same level of the trace instead of beneath it. To group them with the request, start one span of your own before the call and end it after the read loop, so that it covers both.